Audio content, marked by the `type` value `audio`, adds audio information to a prompt message in the Model Context Protocol (MCP), version 2026-07-28. Prompt messages are the messages within a prompt template that a server exposes. The `data` field holds the audio and the `mimeType` field states its format:

```json
{
  "type": "audio",
  "data": "base64-encoded-audio-data",
  "mimeType": "audio/wav"
}
```

The audio data MUST be base64-encoded and include a valid MIME type. Audio content supports multi-modal interactions in which audio context is important.